**How deep `--forward-subagent-text` reaches in Claude Code**

`--forward-subagent-text`, like the environment variable `CLAUDE_CODE_FORWARD_SUBAGENT_TEXT`, makes Claude Code forward messages from subagents at every nesting depth into the `stream-json` output of `claude -p`. It covers subagents spawned with the Agent tool and those started as forked skills. Each nested subagent's messages hold, in `parent_tool_use_id`, the ID of the Agent or Skill tool call that started it, so the full nesting tree can be rebuilt. Subagents spawned by a forked skill, and forked skills started inside a subagent or another forked skill, need v2.1.275 or later.